Two endpoints in a pottery studio's TypeScript backend call `claude-opus-5-6` the same way, yet only one lets the compiler see the fields of the result. The first defines its schema inline, and the second takes a schema produced by a build script.

Both use structured outputs on the Claude API, passing a plain JSON schema to `parse()` through the Claude TypeScript SDK helper `jsonSchemaOutputFormat()`. How the schema is supplied decides the static type of `parsed_output`. Declaring it with `as const` lets TypeScript infer the type from the schema automatically:

```typescript
format: jsonSchemaOutputFormat({
  type: "object",
  properties: { class_name: { type: "string" }, beginner: { type: "boolean" } },
  required: ["class_name", "beginner"],
  additionalProperties: false
} as const)
// response.parsed_output is typed as
// { class_name: string; beginner: boolean } | null
```

A generated schema, like an imported one, leaves `parsed_output` typed as `unknown`. That explains the second endpoint: the API's response still conforms to the schema, but the compiler has no type for it.